A junior engineer on a recruiting-interview app is tidying the include list of a Windows source file and considers moving lines around, since she only cares about fetching the list of attendees. Two of those lines have a fixed order. In the Zoom plugin's Custom UI example for the Zoom Meeting SDK on Windows (anthropics/knowledge-work-plugins), the audio header must come before the participants controller header, and the example marks this with the comment "Before participants!":

```cpp
#include <meeting_service_components/meeting_audio_interface.h>          // Before participants!
#include <meeting_service_components/meeting_participants_ctrl_interface.h>
```

Both headers appear in the example's list of required SDK headers. The example obtains attendees through `IMeetingParticipantsController` and `GetParticipantsList()` when it builds its gallery of participant videos. She should keep `meeting_audio_interface.h` in the file and leave it above `meeting_participants_ctrl_interface.h`.